**Q: MCP Inspector gives me "Connection closed" and no result. I've been reading through my tool code for an hour. What am I missing?**

Check the command that starts the MCP server. The MCP Inspector launches a local server itself using the command you give it, and a typo in that command produces exactly this symptom: no result, only "Connection closed". For a Python server, the launch part is `python` plus the path to the server's file:

```bash
npx @modelcontextprotocol/inspector python path/to/server.py
```

Reread everything after `inspector` character by character, including the file path. This failure looks different from a failed tool call, where the Inspector shows an error message such as "Error executing tool find_available_rooms".